# Pull request: prepare the forms Agent Skill for the Claude API

## Summary

This change restructures our Agent Skill (a `SKILL.md` instruction file plus reference files and scripts that Claude uses in a code execution environment). It was developed on claude.ai and will now also run on the Claude API.

## Changes

**Dependencies declared.** On claude.ai, the environment can install npm and PyPI packages and pull from GitHub repositories. The Claude API environment has neither network access nor runtime package installation. `SKILL.md` now lists the required packages, and each has to be confirmed as available in the code execution tool documentation before merge.

**Separators corrected.** Claude moves through the Skill directory like a filesystem, so backslash paths were replaced: `reference\guide.md` is now `reference/guide.md`.

**Files renamed and regrouped.** Names now indicate content, and directories follow domain or feature.

| Before | After |
|---|---|
| `doc2.md` | `form_validation_rules.md` |
| `docs/file1.md` | `reference/finance.md` |
| `docs/file2.md` | `reference/sales.md` |

**Full examples restored.** The extensive example set that we had trimmed is bundled again. Reference files, data and documentation consume no context tokens until Claude actually reads them.

**Visual layout step added.** Forms are rendered to images so that Claude's vision capabilities can analyze their structure:

```bash
python scripts/pdf_to_images.py form.pdf
```

Claude examines each page image to identify the fields, where they sit and what type they are. `pdf_to_images.py` is our own code, because the Skill's author has to write this script.

## Reviewer tasks

- Check every package, including those that `pdf_to_images.py` imports, against the code execution tool documentation.
- Send real requests and confirm that Claude can navigate the new directory structure.